A redesigned Claude Code project, released in beta on September 17, 2026, divides the work between the user and Claude. The user describes what needs to get done. Claude then manages the rest in four steps: it scopes the request, runs parallel threads to carry it out, reviews what those threads send back, and assembles the result.